**The "4.6 left the model list" notice in Claude Code**

"Your default is now Sonnet 5.6, as 4.6 left the model list" is the kind of message Claude Code displays when it starts in the terminal after rewriting your model setting. It affects Pro, Max, and Ultra users who had Sonnet 4.6 saved in their user settings: Claude Code might replace that value with the `sonnet` alias. Running `claude --model claude-sonnet-4-6` still starts a session on Sonnet 4.6.